Overdue, 30, 60, 90 and 180 days are the lookahead windows that Anthropic's Renewal Watcher template in anthropics/claude-for-legal uses by default. The README advises tuning them when renewal cycles run long (multi-year enterprise MSAs with 12-month notice windows) or short (SaaS order forms under one year). Two places need editing: the matching sections of `alert-writer.yaml`, and the prompt of the worker that applies the tiers, `deadline-calculator`.